**Q: I'm new to this and never set up a pixel or any conversion tracking. Can Claude still tell me whether my ads are working and where to move budget?**

Only in a narrow way. The ad-manager skill in Anthropic's Small Business plugin says that on accounts with no pixel and no conversion event, clicks are the only signal. Claude is told to say plainly that nobody, including the platform, can tell you what the ads produced. It can compare cost per click across campaigns, which shows which creative got attention and nothing more. The skill has Claude offer the tracking fix as its first recommendation, ahead of any budget change, because otherwise "every later recommendation rests on nothing."